Giving Claude Opus 5.5 a computer tool on the Claude API takes a one-field declaration, which needs neither a beta header, a `name`, nor a display size. That declaration is `computer_toolset_20260801`:

```json
{"tools": [{"type": "computer_toolset_20260801"}]}
```

Requests that keep the earlier type fail with a 400 reading `'claude-opus-5-5' does not support tool types: computer_20251124.` The message continues with `Did you mean one of` and lists the types that are accepted. On Claude Sonnet 5.6 and Claude Opus 5.6, `computer_20251124` is refused in the same way, and Amazon Bedrock is no exception for those two models.